Each entry under `gateway.config.routes` in Anthropic's MCP tunnel Helm chart (Claude Platform, research preview) pairs a route name with the address of an upstream MCP server. The sample server uses `echo: http://hello-mcp:9000`. Some managed Kubernetes distributions allocate the Service CIDR outside the standard private ranges, so routes aimed at in-cluster Services may also need `gateway.config.upstream.allowed_ips`.

```yaml
gateway:
  config:
    routes:
      docs: http://docs-mcp.internal:8080
      search: http://search-mcp.internal:8080
```